Library is where shared and archived chats are found in the new look in Claude, the beta layout for the web and Claude Desktop rolling out gradually on Free, Pro, Max and Ultra plans. Shared chats are at Library > Anyone > Shared by you. Archived chats, if you have any, are at Library > filter icon > Status > Archived. To share or unshare a chat, use Share in the upper right corner or the "···" next to the chat's title.